**Do I need a new credential to read the transparency log?**

*I'm new to this. We already pull the Activity Feed from the Claude Compliance API, and now I've been asked to verify Access Transparency events against the transparency log. Should I request another key?*

There's no need. The Access Transparency transparency log (beta), the signed append-only record of those events, is read through the Compliance API, and it accepts the key and scope your Activity Feed integration already uses. Concretely, that is a Compliance Access Key carrying the `read:compliance_activities` scope. If your feed requests succeed with that key today, use the same one for the log's endpoints.